**Connector permissions and Claude Code Managed Settings**

Connector permissions in Claude Enterprise, which control the connectors and tools a custom role can use, compose with Claude Code Managed Settings by most-restrictive. Where the two differ, the stricter one applies in Claude Code. A permissive connector grant doesn't loosen what Managed Settings restrict, and permissive Managed Settings don't loosen what connector permissions restrict. This differs from how several custom roles combine with each other, where the most permissive connector grant applies.